**Q: Our Claude Code self-hosted runners use `--capacity` above one. Can I get every session metric from the runner's endpoint?**

Counters and gauges, yes, but not every metric. Each session is a child process with its own OpenTelemetry metrics, and two settings pass them through:

- `OTEL_METRICS_EXPORTER=prometheus` on the runner host
- `CLAUDE_CODE_ENABLE_TELEMETRY=1` in the session's environment, for example from your wrapper script or from the runner's own environment, which sessions inherit

With both set, each child's counter and gauge instruments appear on the runner's own `/metrics` endpoint beside the runner's series. Histograms don't pass through, and a child metric whose name would collide with the runner's own prefix is dropped. Self-hosted environments are in public beta on Team and Enterprise plans.